The workspace list of an `include` or `exclude` telemetry destination in the Claude API is kept apart from the destination object. A telemetry destination is an OpenTelemetry destination registered for an organization, and the object that describes it does not contain this list. Reading the list takes a separate request that lists the destination's workspaces:

```
GET /v1/organizations/telemetry_destinations/{destination_id}/workspaces
```